**Q: My Claude Code chat panel in VS Code looks different from my colleague's. I toggled the New Look option and nothing changed. Is it broken?**

Probably not; the change needs a window reload. `claudeCode.newLook` switches the design of the chat panel and the sessions list in the Claude Code VS Code extension, and it's available in v2.1.333 or later. After changing it, run **Developer: Reload Window** from the Command Palette in each open window. If you turned it on and the design stays the same, update VS Code and the extension, then reload again.

Its default varies by install, which can explain the mismatch. It's on by default if you first installed the extension at version 2.1.339 or later in an up-to-date VS Code desktop app.